**How to Write MCP Tool Results and Errors That Claude Can Act On**

An MCP tool answers Claude through the text it places in `content[].text`, and Claude reads whatever is there. The steps below follow the tool-design reference of the `build-mcp-server` skill, which belongs to the `mcp-server-dev` plugin in the anthropics/claude-plugins-official GitHub repository.

**For structured data,** return JSON with `JSON.stringify(result, null, 2)`. Raw HTML should not be returned.

**For a mutation,** meaning a call that changes something, send a short confirmation such as "Created issue #123". A bare success with no identifier is a mistake: after a create call that answers only "ok", Claude can't reference what it made. More generally, include any IDs that Claude will need for follow-up calls.

**For a very large result,** truncate it and state that you did, as in "Showing 10 of 847 results. Refine the query to narrow down." Do not pass along megabytes of unfiltered API response.

**For a failure,** return an MCP tool error instead of throwing an exception that crashes the transport. A tool error sets `isError: true` and carries a text message in `content`, with enough detail for Claude to recover or retry differently:

```typescript
if (!item) {
  return {
    isError: true,
    content: [{
      type: "text",
      text: `Item ${id} not found. Use search_items to find valid IDs.`,
    }],
  };
}
```

The second sentence of that message names another tool, `search_items`. According to the reference, this hint is what turns a dead end into a next step.